**I always hand-roll tool loops for control. Is that still the sensible default in Go?**

*Years of habit: I distrust helpers and write the request, execute, respond cycle myself.*

For Claude API tool use in the Go SDK, the default points the other way. The tool runner (`BetaToolRunner`, in beta) is recommended over a manual loop. Writing the loop yourself is the right choice when a tool call needs a person's approval first, when you want custom logging, or when execution is conditional. Async tools also need a manual loop, because the runner doesn't support them. A deploy tool that waits for an engineer's go-ahead fits the manual approach, while a weather lookup that can simply run belongs in the runner.